A 25x rise in continuous integration (CI) job volume within six months put heavy strain on the service Anthropic uses to choose which tests run on a change. Three patches came and went before a redesign solved the problem in a lasting way. Sachin Malhotra told that story in a piece Anthropic released on September 14, 2026, under the title "Agentic coding is straining CI. Here's how we scaled test impact analysis at Anthropic."